**Q: My Python script makes several Claude Skills calls in a row. How do I get one token total for the whole run?**

Keep a running tally from each response's `usage` values. The Claude Cookbook notebook "Claude Skills for financial applications" (October 15, 2025, Anthropic SDK 2.0.0 or later) starts a dictionary at zero, passes `show_token_usage=False` to its own `create_skills_message` helper, and adds the input and output counts after every step:

```python
pipeline_tokens = {"input": 0, "output": 0}

pdf_response, pdf_results = create_skills_message(
    client,
    pdf_pipeline_prompt,
    [{"type": "anthropic", "skill_id": "pdf", "version": "latest"}],
    prefix="pipeline_3_documentation_",
    show_token_usage=False,
)
pipeline_tokens["input"] += pdf_response.usage.input_tokens
pipeline_tokens["output"] += pdf_response.usage.output_tokens
```

The notebook's Excel and PowerPoint steps end with the same two additions, using their own response objects.